`nickname` appears among the claims of a Claude Managed Agents workload authorization grant (an agent-identity JWT, in beta by request), but an authorization server must not use it for authorization. The agent is identified by the combination of `iss` and `sub`. In these claims, the first two values identify the agent and the third plays no part in the access decision:

```json
{
  "iss": "https://identity.anthropic.com/issuers/iss_abcdefghijklmnopqrstuv",
  "sub": "wimse://identity.anthropic.com/issuers/iss_abcdefghijklmnopqrstuv/agent/agent_011CYm1BLqPXpQRk5khsSXrs",
  "nickname": "Ticket triage"
}
```